`RecordingStatus` is an enum in the Zoom Video SDK for Windows that names the status of a recording. The API reference shipped with the partner-built Zoom plugin in anthropics/knowledge-work-plugins gives it five values: start, stop, pause, connecting and disk full. The values use the short prefix `Recording_`, and neither they nor the enum's own name begin with `ZoomVideoSDK`.

```cpp
enum RecordingStatus {
    Recording_Start,
    Recording_Stop,
    Recording_Pause,
    Recording_Connecting,
    Recording_DiskFull
};
```